After drafting a unit on contract law with an AI tool, Professor Adeyemi feels uneasy. He hasn't confirmed that the case summaries are right, he has no record of which parts the AI produced, and he holds his students to honesty rules that he wants to meet himself.

Those worries correspond to Diligence, one of the 4Ds of the AI Fluency Framework alongside Delegation, Description, and Discernment. In the Claude Academy course "AI Fluency for educators," practicing Diligence in AI-assisted course development has three parts: verifying accuracy, documenting AI's role, and maintaining academic integrity. For the contract law unit, Adeyemi would check each case summary for accuracy, write down what the AI contributed, and make sure the finished unit upholds academic integrity. The course lists this practice among the things participants can do by the end.